A brief, a dataset, or a thread can each serve as the starting material for a draft written by Claude inside Microsoft Word. Given one of them, Claude produces sections that use the user's heading styles, fills in tables where they sit, and leaves the numbering intact. For documents already under way, it makes its edits as tracked changes, answers comment threads, and applies company styles when updating content. Anthropic calls this Claude for Word, part of Claude for Microsoft 365.